**Q: My code waits for a Message Batch's status to become "completed" or "failed", and it never matches. What values should I check for?**

Neither of those strings is a valid value. In the Message Batches API, the batch object's `processing_status` field takes exactly one of three values: `"in_progress"`, `"canceling"` or `"ended"`. Check for `"ended"` to know that processing is over. Batch processing ends when every request has succeeded, errored, been canceled or expired, so that single value covers good and bad outcomes alike. Success and failure are counted per request in the `request_counts` field. Watch the spelling as well: the value is `"canceling"`, with one "l", and `"in_progress"` uses an underscore.